**curl for pulling an uploaded file vs. a generated one?**

The calls differ in one path segment. For an ID from a message's `files` array, send this to the Claude Enterprise Compliance API:

```bash
curl --fail-with-body -sS \
  "https://api.anthropic.com/v1/compliance/apps/chats/files/claude_file_01UaT9wBcDfGhJkLmNpQrSv7/content" \
  -H "x-api-key: $ANTHROPIC_COMPLIANCE_ACCESS_KEY" \
  -H "anthropic-version: 2026-10-21" \
  --output "dashboard_mockup_v1.pdf"
```

For an ID from `generated_files`, the array of files the assistant created through tool use, change `files` in the path to `generated-files`, which gives `/v1/compliance/apps/chats/generated-files/{file_id}/content`. The headers stay the same. The `x-api-key` value must be a Compliance Access Key with the `read:compliance_user_data` scope; an Admin API key gets 403 Forbidden. Choose the local file name yourself with `--output`.